# Whose account fixes it? An escalation guide for Claude Models on Google Cloud (Anthropic managed)

Several setup problems with Claude Models on Google Cloud (Anthropic managed) depend on which account or person is acting. Account setup calls for three kinds of access: permission to purchase in Google Cloud Marketplace on the billing account, permission to enable services on the project, and an IAM role that allows opening the Claude Console. Among the three predefined roles, only `roles/claude.admin` on the project opens the Claude Console.

**The purchasing account.** Suppose `gcloud services enable` can't find `anthropic-managed-claude.cloudpartnerservices.goog`, the Marketplace service that attributes usage to the subscription. Repeat the command as the account that completed the Marketplace purchase.

**The Anthropic account representative.** This is the other option when that same service can't be found.

**The contact email address.** Setting up the Anthropic organization sends a setup link to a contact address that you enter. If the link shows "Signed in as a different account", no escalation is needed. Click **Log out and continue**, then proceed with that contact address.

**The Google Workspace or Cloud Identity administrator.** A Google page that says "Access blocked" goes to this person. Ask them to allow the Claude Console in Google Workspace.

**No one at all.** A Usage page in the Claude Console that is blank after the first API call may only need time, because usage data can take a few minutes to arrive.